Writing about retirement, a journalist asks why faster paperwork for advisors should matter to people who have no advisor at all. Anthropic addressed this when it announced Claude for Financial Advisors, its suite of connectors and workflow skills for advisors' research, prep and documentation. It cited EBRI's 2026 Retirement Confidence Survey, in which over four in 10 American workers said they don't know who to go to for good financial or retirement planning advice. Anthropic then argued that time an advisor saves on prep and paperwork can go to a current client, or to a new household that the advisor doesn't yet have capacity to serve. The journalist can attribute the survey figure to EBRI and the argument about saved time to Anthropic.